Teams that restrict their Claude Platform or Claude Enterprise organization to certain IP addresses should expect that the controls and the way they behave may be different later. The reason is that IP allowlisting is still a beta feature. As for the terms that govern it, these are the organization's own agreement with Anthropic, for example the Commercial Terms of Service and the Service Specific Terms.